**Q: Do I have to configure signing keys and replay protection up front when I register an issuer on the Claude API, or can I send less?**

Two fields are enough. A minimal Create Federation Issuer body (`POST /v1/organizations/federation_issuers`) holds only `issuer_url` and `name`:

```json
{
  "issuer_url": "https://token.actions.githubusercontent.com",
  "name": "github-actions"
}
```

This body omits `jwks` and `check_jti`, and the example response for it shows `jwks.type` as `"discovery"` and `check_jti` as `true`, which are their defaults. Discovery means signing keys are resolved through OIDC discovery, so without a `discovery_base` the issuer URL must be publicly reachable over HTTPS. With `check_jti` true, tokens carrying a `jti` claim are single-use, while tokens without one are accepted with no single-use enforcement.